Cleaning up her inbox, a freelance translator named Noor finds several messages from Claude Academy after a week in which she finished one course after another. She scrolls to the bottom of each one looking for an unsubscribe link and hunts through settings for a notification switch.

Neither search will turn anything up. Claude Academy currently sends only one kind of email: a completion notification when a learner earns a completion badge, the credential for passing a course's quizzes. Because that message is a transactional record of the credential, it has no unsubscribe option. Noor's cluster of emails matches the badges she earned that week, and Academy has no other mailings for her to turn off.